**Q: I'd like a Claude Code slash command where I type two values after the name, like an environment and a version, and each lands in a different spot in the prompt. Is that possible?**

Yes, with positional arguments. `$1` in the command body stands for the first value and `$2` for the second, and the `argument-hint` frontmatter field documents what each one should be. Anthropic's command-development skill, part of the plugin-dev toolkit, shows exactly this case:

```markdown
---
description: Deploy to environment
argument-hint: [environment] [version]
---

Deploy to $1 environment using version $2
```

The hint lists the environment first and the version second, matching the order of `$1` and `$2` in the prompt. If you want all arguments as a single string instead, use `$ARGUMENTS`.